**`allowed_hosts`, `user_location` and related fields in Java, PHP, C# and Go**

`allowed_domains`, `blocked_domains`, `allowed_hosts`, `user_location` and `max_content_tokens` are web-related fields of Claude Managed Agents (beta header `managed-agents-2026-04-01`) whose spelling varies by SDK. Java and PHP write them as `allowedDomains`, `blockedDomains`, `allowedHosts`, `userLocation` and `maxContentTokens`. C# and Go use `AllowedDomains`, `BlockedDomains`, `AllowedHosts`, `UserLocation` and `MaxContentTokens`. In C# and Go, the toolset's `configs` is also capitalized, as `Configs`.